A budget controller at a retailer used to receive emails when a Claude workspace approached its spending cap. The emails stopped, and she wonders whether someone edited the list of recipients.

Her platform administrator can check with the Compliance API. The activity feed at `GET /v1/compliance/activities` logs `workspace_spend_limit_alert_emails_updated` each time the spend limit alert email recipients are updated for a workspace.

```bash
curl -g "https://api.anthropic.com/v1/compliance/activities?activity_types[]=workspace_spend_limit_alert_emails_updated" \
    -H 'anthropic-version: 2026-10-21' \
    -H "Authorization: Bearer $ANTHROPIC_COMPLIANCE_API_KEY"
```

Each entry may include `alert_emails`, an array of strings, and `workspace_id`. The administrator picks out entries for the controller's workspace and looks for her address in `alert_emails`. Both fields are optional and nullable, so an entry may come back without them.